Kwame is adding his nonprofit's very first repository on the Claude Ship page in Organization settings, where the **Repositories** table is still empty. After he picks the repository, a dialog asks what Claude does on the repositories he adds. He hasn't set any budget yet and hesitates.

This dialog opens when no repository is listed yet, and its choices have costs. **Code review** is selected by default, and Code Review is billed. Selecting **Steward** turns on PR Steward, the feature that pushes fixes to pull requests, for the organization and for those repositories before a spend limit has been set.

For PR Steward setup, Kwame should click **Not now**. The repository stays listed, and he can go through the remaining steps in order, including setting the monthly limit before turning PR Steward on for the repository.